When a team using Ando wants a small app for a workflow, say a triage tool, a way to collect structured input, or an interactive view the team shares, the Ando plugin for Claude has a skill for that job. It covers design, validation and publication of the miniapp to its intended audience, and it can refine an existing miniapp as well as build a new one. That skill is ando-build-mini-app.